**Q: For the Claude API beta where a system message only lasts one turn, my notes say the header is `mid-conversation-system-clear-at-2026-08-21`. Did I copy that correctly?**

You did. `mid-conversation-system-clear-at-2026-08-21` is the beta header for turn-scoped system messages on the Claude API. The feature itself is controlled by `clear_at`: when it is set to `next_user_message`, the system message renders for the current turn only and then remains in history at no token cost. Anthropic announced this beta in the Claude changelog on September 1, 2026. Take care not to mix it up with `mid-conversation-output-config-2026-07-01`, which starts with the same words but is the header for per-message effort.